**Handover notes: the key behind our developer-tools sync job**

You are inheriting a scheduled job that keeps Claude Code and our Slack setup aligned with a configuration repository. It authenticates with an Enterprise Admin API key that holds four scopes, or permissions:

```text
read:claude_code_managed_settings
write:claude_code_managed_settings
read:claude_tag
write:claude_tag
```

**The Claude Code half.** This part calls the Claude Code Managed Settings API, which is in beta. The job first reads the current state: whether managed settings apply organization-wide or by group, the order of the groups, each group's settings, and the defaults that cover everyone else. It then applies differences with the write scope, which can create, replace, or delete a group's settings, set, replace, or clear the defaults, reorder groups, and flip between the two application modes.

Both of these scopes are confined to the organization where the key was created. If someone asks you to point the job at a second organization, this key will not manage Claude Code settings there.

**The Slack half.** Claude Tag is Claude acting as a teammate in Slack. Its access is grouped into Bundles, each a named set (connectors and repositories, for example) that Claude can use in a channel or workspace. The job compares Slack settings and Bundles using `read:claude_tag`. With `write:claude_tag` it sets up and removes channels, attaches and detaches Bundles, changes settings, and updates a Bundle's instructions, repositories, plugins, credentials, and domains.

**Do not trim the read scopes.** Neither write scope covers read endpoints, and the comparison step depends on them.